Sales keeps asking a product manager when features will ship, and engineering keeps warning that some work waits on other work. He has to show the plan for the coming releases without promising more than the team can deliver. The Presentations & Slides Design - Automations.app plugin in the Claude marketplace has a skill for this, product-roadmap-deck. Its listing says that the skill creates product strategy, roadmap and release-readiness slides with dependencies, milestones, tradeoffs and honest commitments. Dependencies cover the work that waits on other work, milestones mark points along the plan, tradeoffs show what is given up, and honest commitments address his worry about overpromising. The listing presents the plugin's 23 skills as being for PowerPoint, Google Slides and other decks, and he can install it from the "Add to Claude" button.